# Comparing model generations at fixed effort: a chart-reading case

Holding the effort level constant makes a comparison between two generations of a model easier to read. Anthropic's Chartography measurements supply such a case. Chartography is Surge AI's 2026 chart-reading benchmark, and Anthropic used the complete released set of 100 questions with its own implementation on Claude Managed Agents and the standard cloud sandbox; configurations that included an advisor model used the Managed Agents advisor. Claude Opus 5 was measured alone on August 6 and 9, 2026, and Claude Opus 5.5 on September 20, 2026.

At `low` effort, Opus 5 scored 49 and cost $0.16 USD a chart. Opus 5.5, also at `low`, scored 68.7 and cost about $0.03 USD. The newer model gained nearly 20 points while the price fell. Claude Fable 5.1 at `low` landed between the two on score, at 62.5, and cost $0.15 USD, so it too scored lower and cost more than Opus 5.5.

Run-to-run variation determines how much weight each gap can bear. Every score pools two runs, or three in the case of Opus 5.5, and repeated runs of one configuration spread by up to 10 points. The gap between Opus 5 and Opus 5.5 is about twice that spread. The 6.2 points between Opus 5.5 and Fable 5.1 fall inside it.

None of these numbers transfers outside the experiment. Claude Sonnet 4.6 did the grading in place of the benchmark's reference judge, and the models worked with tools, which rules out comparison with the published leaderboard. The Chartography results in the Claude Opus 5.5 system card are also separate, since they come from a different grader and from `max` effort.